A Code turn in Claude Desktop that pauses until the user selects **Continue** can mean that Auto mode's review has moved from the model provider behind the LLM gateway to Claude Code's built-in safety check, a temporary fallback. Only Code sessions running on the device pause this way. Tasks, scheduled tasks in Code, and Code sessions on SSH hosts carry on without waiting and display a notice instead of a card. Card and notice use identical wording: **Auto mode switched to its built-in safety check for this session**.